**Q: Where does the law-student exam-forecast skill get my class details, and what file types can I give it?**

In the claude-for-legal law-student plugin, exam-forecast begins by loading a configuration file:

```
~/.claude/plugins/config/claude-for-legal/law-student/CLAUDE.md
```

That file supplies the class, the professor, the exam format and the syllabus, if the syllabus was captured there. The skill then takes the past exams you provide, which can arrive as PDFs, pasted text or file paths. You can also supply the syllabus for the current class. It is an optional input, used to establish what has been covered to date.